Before an option is priced, the LSEG Financial Analytics Plugin's volatility workflow finds out which types, expiries and strikes are available for the chosen underlying. The lookup is one instruction:

```
Call `option_template_list` for the underlying. Identify available types, expiries, and strikes.
```

It is the third of six steps in `/analyze-option-vol`, placed directly ahead of the pricing step.